A case manager has a client file of well over a thousand pages: typed reports, scanned bills and forms full of tick boxes. He wonders how software can read all of it without a huge bill. AI Drafts, EvenUp's drafting product, which is supported by Claude, reads records on a cost ladder and climbs only as far as each page requires. It uses real text first. Next comes standard OCR, which turns page images into text. Claude's vision is reserved for the scanned bills and checkbox forms that neither can handle. Vision costs the most to run, and Anthropic's case study says it earns that cost because a misread number hurts the client directly. Either the demand asks for too little, or the adjuster catches the error and the firm's credibility goes with it.